Students in an online statistics course type homework questions, and Claude runs calculations to check their answers. The course platform was built on Claude Opus 4.1, and its one engineer is listing everything to touch before moving to Claude Opus 5.6. The request declares a tool of type `code_execution_20250522`, and she wonders whether it belongs on the list.

It does, as a recommended item. That type is an earlier version of the code execution tool, the tool that lets Claude run code. For a migration from Claude Opus 4.1 to Claude Opus 5.6, Anthropic's advice to anyone using `code_execution_20250522` is to consider upgrading to `code_execution_20260521`.

The text editor tool is treated more strictly in the same migration: Claude Opus 5.6 accepts only `text_editor_20250728`. If the platform declares both tools, the engineer must change the editor version and should weigh the code execution upgrade.